**Lab exercise: measuring the five effort levels of Claude Fable 5.1**

*Goal.* Find the cheapest effort level at which a workload keeps its quality. Effort is the primary control for trading intelligence against latency and cost on Claude Fable 5.1.

*Materials.* Your own eval set, including a few tasks that need a search or retrieval tool and a few that end in a long deliverable.

1. Run the set at `high`. This is the default level and the recommended baseline. Record score, latency and cost.
2. Repeat at `low`, `medium`, `xhigh` and `max`. Do this even if a table of results from Claude Fable 5 already exists, because a level name doesn't stand for the same amount of thinking on different models.
3. Compare the `medium` row with your Claude Fable 5 results. At `medium`, Claude Fable 5.1 roughly matches Claude Fable 5 at lower cost.
4. Open the `low` transcripts for the search tasks and count tool calls. At `low`, Claude Fable 5.1 calls search and retrieval tools less often and may answer from memory.
5. Open the `xhigh` and `max` transcripts for the long tasks. At these levels Claude Fable 5.1 can think for longer before it writes a long deliverable. Note any run that was slow or hit `max_tokens`, and leave room for the output before running it again.
6. Read the text between tool calls at each level. Claude Fable 5.1 gives fewer user-facing updates in long tool-calling turns than Claude Fable 5, and more noticeably so as effort rises.

*Write-up.* For each task type where latency or cost exceeds what the task warrants, state whether `medium` or `low` held quality in your evals. Step down only for the task types where it did.